**Why have Claude wrap its ticket summary and label in XML tags? My router only needs the label.**

The tags are what let you pull out the label alone. With the summary in `<summary>` tags and the label in `<intent>` tags, a regular expression can extract each one separately, and your code can act on either part independently. Using just the intent to decide who gets the ticket is one such case.

In Python, where `text` is the text of the Claude API response:

```python
import re

def parse(text):
    summary_match = re.search(r"<summary>(.*?)</summary>", text, re.DOTALL)
    intent_match = re.search(r"<intent>(.*?)</intent>", text, re.DOTALL)
    summary = summary_match.group(1).strip() if summary_match else ""
    intent = intent_match.group(1).strip() if intent_match else ""
    return summary, intent
```